**Q: I tested Claude Code with a clean config in PowerShell, and now every `claude` launch in that window ignores my usual setup. I thought the variable was one-shot?**

It's one-shot in the Bash or Zsh form of the command, but not in PowerShell. The PowerShell recipe, run from an empty directory, is:

```powershell
$env:CLAUDE_CONFIG_DIR = "$HOME/claude-clean/config"
claude --setting-sources user
```

`CLAUDE_CONFIG_DIR`, which replaces `~/.claude` as the configuration directory, stays set for the rest of that PowerShell session. Later `claude` launches in the same window keep using the clean directory. To return to your usual directory, run this before the next launch:

```powershell
Remove-Item Env:CLAUDE_CONFIG_DIR
```